**Q: The TLS cert on our Claude apps gateway is due for renewal. I assume that's invisible to Claude Code users, like any other cert swap?**

It isn't, because the Claude Code CLI pins the Claude apps gateway's TLS leaf certificate per hostname. Before you rotate or renew, publish the new certificate's SHA-256 fingerprint beside the current one so developers can compare it with what they're shown.

Once the certificate changes, everyone who signed in through `/login` must run `/login` again and accept the trust prompt. Some developers get a second step: if your gateway policy includes settings that need approval, that approval dialog appears again after they accept the new certificate. Mention both prompts when you announce the renewal.